Notifications for a ski-resort app come from a Python service built on an event loop. To have Claude phrase the morning snow report, the developer pushed each call into a background thread, worried that an ordinary blocking client would hold everything else up.

The thread wrapper can be dropped. Alongside the standard client, `anthropic.Anthropic()`, the Anthropic Python SDK for the Claude API includes an asynchronous counterpart, created with `anthropic.AsyncAnthropic()`:

```python
import anthropic

client = anthropic.Anthropic()             # standard client
async_client = anthropic.AsyncAnthropic()  # async client
```

Both classes ship in the same package, installed with `pip install anthropic`, so the snow-report service adds no new dependency. It constructs `AsyncAnthropic` in place of `Anthropic` and uses that object from its asynchronous code.